**Q: Is there a concrete TypeScript example of the kind of input check that MCP's SEP-1303 is about?**

SEP-1303, a Final Model Context Protocol (MCP) proposal created 2025-08-05 and kept as a historical record, uses this `zod` validation schema from a flight booking tool:

```typescript
departureDate: z.string()
  .regex(/^\d{2}\/\d{2}\/\d{4}$/, "date must be in dd/mm/yyyy format")
  .superRefine((dateStr, ctx) => {
    const date = parseDateFr(dateStr);
    if (date.getTime() < Date.now()) {
      ctx.addIssue({
        code: z.ZodIssueCode.custom,
        message:
          "Dates must be in the future. Current date is " +
          formatDateFr(new Date()),
      });
    }
    return true;
  })
  .describe("Departure date in dd/mm/yyyy format");
```

The regex enforces the dd/mm/yyyy format. The `superRefine` step handles past dates: it calls `ctx.addIssue` with the code `z.ZodIssueCode.custom` and a message that ends with the current date. Only the regex can be described in the tool's input JSON schema.